Long output that gets cut off doesn't have to be restarted from the beginning. If a Claude API response ended at the server timeout, with `pause_turn` or at `max_tokens`, it may carry a token for resuming. Send that resumption token back along with the complete blocks from the response, and Claude continues where it left off. This beta capability, launched December 22, 2026 behind the `resumption-2026-10-08` header, is called Resumable Messages.